If the browser in Claude Code opens only local development servers on the latest Claude desktop app, and neither users nor Claude can open the desktop app's side-panel browser, an organization setting can explain both. Claude in Chrome carries on as before in this situation. This is what happens on a Team or Enterprise plan after an Owner or Primary Owner switches off the **Built-in browser** setting.